**Q: I've run plenty of benchmarks and normally take wall-clock time as latency. tau2-bench's `results.json` has a top-level `duration`, so that's my latency number for a model sweep, right?**

It's the wrong field. The eval-audit-and-sweep skill in Anthropic's "Picking the Right Model" workshop says not to use the top-level `duration`, because it includes retry backoff and the turns of the user simulator, the model that plays the user in the conversation. The skill's latency metric for a tau2-bench sweep is agent generation time per task. You compute it by summing `messages[*].generation_time_seconds` over the messages with `role == "assistant"` in each simulation, which leaves out the backoff and the simulator's turns.